**The chart's done and now I have to write it up, which I always dread. Will Claude draft the text, and can it keep me from overstating things?**

Claude can do both in the same conversation. Once it has charted your CSV in the Claude app, ask for the report paragraph based on what the chart showed, and ask where caution is needed:

```text
Write the paragraph about attendance and GPA for my report, based on what the chart shows. Flag where I should hedge.
```

The draft comes back with the places to hedge included, and you edit from there. For a researcher heading into a committee meeting with survey results, that paragraph is the piece to bring along.